**Guidance from a model, with no other agents involved**

An agent can be allowed to ask a model for advice while being barred from delegating and from starting background runs, because Claude Managed Agents (beta) switches these three abilities independently. Advice is configured by naming a model rather than listing agents, and that model is required once the ability is enabled. All of it lives in one `multiagent` block, under `workflows`, `subagents` and `advisor`:

```json
"multiagent": {
  "type": "multiagent_20261001",
  "workflows": { "type": "disabled" },
  "subagents": { "type": "disabled" },
  "advisor": { "type": "enabled", "model": "claude-opus-5-6" }
}
```

Amazon Bedrock supports neither this type nor advisors.